`buildChain` assembles the chained skills, meaning those handed off alongside the primary skill, in the example `zoom-general` router of the partner-built Zoom plugin (anthropics/knowledge-work-plugins). It adds `zoom-oauth` when any of eight signals is set: OAuth, REST API, MCP, webhooks, websockets, phone, team chat or virtual agent. A Rivet signal adds `rivet-sdk` as an optional server framework. Skills go into a `Set`, and the primary skill is removed before the function returns.

```ts
// Auth chaining.
if (s.oauth || s.restApi || s.mcp || s.webhooks || s.websockets || s.phone || s.teamChat || s.virtualAgent) {
  chain.add('zoom-oauth');
}

// Optional server framework.
if (s.rivet) chain.add('rivet-sdk');
```